The switch date bundles three Anthropic actions when a new key replaces the ECDSA key of the Access Transparency log (beta, Compliance API). Signing with the new key starts. The release of the `axt-verify` verification tool that carries the new key is published. The latest checkpoint (signed commitment to the log) of every organization is reissued under the new key, including the checkpoints of logs that have not grown.